**Q: Why does Claude Code ask me to approve permissions again after `--fork-session`, when `/branch` never does? I assumed they were the same thing.**

Both create a copy of the conversation, but they differ in which process runs it. `/branch` copies the transcript up to the point where you ran the command, then switches the Claude Code process that's already running to write to the copy. Since the process is the same, the "Allow for this session" permission grants you gave earlier still apply in the branch.

Forking from the command line into a separate process works differently:

```bash
claude --continue --fork-session
```

That new process starts without your grants, so you re-approve them there. Use `/branch` from inside the session when you want existing grants to carry over.